# Naive and Batched Rolling Buffers Compared

A rolling buffer is the simplest method for bounding the token count of a computer use agent. It keeps only the N most recent screenshots, and before each API call it swaps older image blocks in the message array for a short placeholder, such as a text block reading "[Image omitted]". Anthropic's May 13, 2026 article on computer and browser use with Claude distinguishes two ways of running one.

| | Naive buffer | Cache-aware (batched) buffer |
|---|---|---|
| When images are dropped | One at a time, as each ages out | In a single pass, once a threshold is exceeded |
| Effect on the prefix | Changes on every turn | Byte-identical for several turns at a time |
| Effect on the prompt cache | Invalidated continuously | Invalidated once, then stable again |

According to Anthropic, the naive version is the reason rolling buffers became known for breaking caching, and batching is the fix.

The batched pattern that Anthropic tested uses two parameters. The newest `keep_n` screenshots stay at full resolution. When the total number of screenshots exceeds `keep_n + interval`, the oldest `interval` of them become placeholders in one pass. Until the next pruning event, the message array stays byte-identical across turns, so cache breakpoints continue to hit.

Anthropic suggests starting with `keep_n = 3` and `interval = 25`, and both values can be tuned. Raising `interval` reduces how often pruning happens, which improves cache efficiency, but it also leaves a longer tail of full-resolution screenshots in context, which costs more tokens. The advice is to measure cache hit rate and total input tokens on a representative trajectory and then adjust.